A storage outage lasting beyond 24 hours and an ignored misuse review can lead to the same place for a platform serving Claude on Amazon Bedrock. If an unavailable bucket or key isn't made accessible again in that time, all end customers relying on it are exposed. If one customer's Safety Cases get no answer and Anthropic fails to reach the platform, that customer is exposed, and the platform's Anthropic account team handles the request to restore access. What's at stake is access to the models covered by Enterprise Frontier Safeguards (EFS).